The two-part `owner/repo#123` form is the only issue reference that Claude Code converts into a clickable link in an interactive session. The two parts are the owner and the repository name, followed by the issue number. A bare reference such as `#123` lacks both parts, so Claude Code leaves it as plain text. Even the full form needs a terminal that supports hyperlinks before it can be clicked.